**We enabled "Certified queries" but nobody can certify one yet. Also, if we disable it later, does Claude lose access to the saved queries?**

Enabling it is only one step: an admin must also choose a plugin to store the queries before any can be certified. And disabling it does not remove access. Claude can read the stored queries wherever that plugin is installed, even when the setting is false.

The Compliance API reports this admin setting, found under "Data", as the boolean `claude_data_certified_queries_enabled` at GET `/v1/compliance/organizations/{organization_id}/settings`. The value tells you whether the organization can certify Claude Data queries and artifacts as trusted.